`claudeAiImport.automatic3pImport`, the setting that brings content to a computer's new organization in third-party deployments, changed what it did without asking in Claude Desktop v2.31226.0 (2026-10-08). The Cowork memory and global instructions it brought over were used at once. Scheduled tasks, plugins and skills arrived on or off as they had been. Only a brought-over project's instructions waited for the user to accept them before new tasks used them. The change could also reach computers that had moved organizations under an earlier release, at their first launch on this version.